Long-horizon agentic work and demanding reasoning are two reasons to look past the usual starting model on Claude Platform, which is Claude Opus 5.6 for most workloads. A third reason is evaluation results that stay inadequate after Claude Opus 5.6 has been tried at higher effort. The model recommended in those three situations is Claude Fable 5.2. If zero data retention is in use at the organization, the data retention requirements need checking ahead of selecting Claude Fable 5.2 or Claude Opus 5.6.